**How does fallback interact with Resumable Messages?**

*We have Resumable Messages turned on. If a refusal interrupts the text and another model steps in, does it pick up mid-sentence? And am I covered on the resume request?*

It starts over. With Resumable Messages on, the fallback model in server-side fallback (the beta Claude Messages API feature that retries a refused request on another model) begins the interrupted text again. It does not continue from where the first model stopped.

On your second question, coverage has a gap. A request that resumes after hitting `max_tokens`, or after the server timeout, gets no fallback at all. Code that sends those resume requests should be ready for a `stop_reason` of `refusal` with no second model having tried.